**Q: I've only ever thought of prompt caching as a way to save money. Does it do anything for speed on the Claude API?**

It can. An agent resends the same tools, system prompt and conversation history on every call, and without caching the model must reprocess all of it before it outputs anything. Prompt caching stores content the model has already seen so later calls skip that work, which makes it a lever for time to first token (TTFT), the wait before any response appears.

The savings grow with the size of the repeated prefix and the number of calls reusing it. In a Claude Cookbook test published November 2, 2026, short tasks on Opus 5.5 at medium effort (3.5 calls, about 17,000-token prompts) saw no significant change in wait, while cost per task fell 85%.